Spend per run dropped nicely after a data team squeezed the output ceiling on its Claude API agent, which repairs broken ETL (extract, transform, load) scripts. A week later the backlog of unrepaired scripts is longer, and the team cannot tell whether it saved anything.

Probably it did not. The ceiling is `max_tokens`, and lowering it is not a reliable way to reduce cost per solved task. In Anthropic's coding runs, a tight cap cut off a large share of attempts, and few of those were solved. Capped runs spent less per attempt but bought proportionally fewer solves, so cost per solved task did not improve.

The team should measure spend per repaired script, count `stop_reason: "max_tokens"` as a failure, and restore a backstop value. That value is 64,000 for agentic work, streamed, unless the target model's section of the Effort parameter documentation recommends another number.